"The key is registered, so what points my workspace at it?" The question comes from a developer of a crossword-generator app who has just recorded the team's own AWS KMS key with Anthropic and holds the returned `key` object in Python.

Two steps remain for a customer-managed encryption key (CMEK) in the Claude Platform Admin API, and their order is fixed: validate first, attach second. Attaching is done on the workspace, through the workspace update call, by passing the key's ID as `external_key_id`.

```python
client.beta.organization.external_keys.validate(key.id)
client.beta.organization.workspaces.update("wrkspc_...", external_key_id=key.id)
```

Here `key` is what `external_keys.create` returned and `"wrkspc_..."` is the target workspace's ID. The `client.beta.organization` accessor ships in SDK releases from August 26, 2026 on. On Claude Platform on AWS, the validate step does not exist and the client differs.